The "closing the loop" play in Anthropic's AI-native SDLC playbook starts with detection. The service owner or platform engineer picks one metric with a stable rolling baseline, such as CI test failure rate, post-deploy 5xx rate or PR cycle time. They then write a detection script, typically the mean and standard deviation over a rolling window with Western Electric or similar rules, so the resulting control bands catch slow drift as well as spikes. The script is version controlled and unit tested, and detection stays entirely deterministic, with no model involved.